**Running your own code when something happens in Claude Code**

A developer may want a function to run at a particular moment in Claude Code, such as when Claude calls a tool, when a prompt is submitted, when a model request is made, or when a session starts or ends. Each of those moments is a named event, and a mod can attach a function to it. The attached function is called a hook, and the call that registers it is `on(eventName, handler)`. In JavaScript, a hook for submitted prompts looks like this:

```javascript
on('prompt.submit', async ($, e, next) => {
  return next(e)
})
```